Marta leads a small backend team and keeps her architecture drawings and design notes in Eraser. She also talks through design changes with Claude most afternoons, and she wants those conversations to reach her drawings without switching windows and redoing the work by hand.

The Claude marketplace has a listing named Eraser, at claude.com/marketplace/plugins/eraser, that covers this. Its summary reads "Generate, manage, and update Eraser diagrams and files". The listing says that it lets users generate, create, read and update diagrams, documents and files in their Eraser workspace directly from Claude.

For Marta, reading and updating cover the drawings and notes that already exist, while generating and creating cover new ones. To set it up, she opens the listing and selects its "Add to Claude" link, which opens in a new tab.